A developer building a trip-planning assistant estimates how much room the first exchange takes by counting only the traveler's question and Claude's visible reply. The estimate comes out low every time Claude reasons first and then asks to look up flights.

The count is missing several parts. When a Claude API request combines thinking with tool use, the first turn's input has two components: the tools configuration and the user message. Its output has three: a thinking block holding Claude's reasoning, a text response, and a tool use request. All five occupy the context window, the text Claude can reference while generating, which includes the response itself. The three output components are all billed as output tokens. The developer should add the tool definitions, the thinking and the flight lookup request to the tally, and read the response's `usage` field to see what the request consumed.